Every night, a city's public works system has an agent go through streetlight complaints: filing repair tickets, escalating repeat failures, and closing fixed ones. The developer tries to write grading criteria for the run and cannot name a thing to grade.

That difficulty points to the right choice in Claude Managed Agents (beta). A session or scheduled run whose work is changing records in outside systems, such as filing, escalating or closing tickets, kicks off with `user.message`. It does not use `user.define_outcome`, the event that sets an outcome, meaning a task whose artifact is graded against a rubric and revised.

The answer changes if the run also produces an artifact. Suppose the department later wants the same nightly run to write an outage report as well as update tickets. When a run does both, the artifact decides, so that version keeps an outcome.